**Q: We'd like Claude to work with our Grafana Cloud data. I'm assuming that means standing up and running our own MCP server for the Grafana Cloud plugin, correct?**

No. According to its listing in the Claude marketplace, the Grafana Cloud plugin works "through a single hosted MCP endpoint with no self-hosting required." The MCP endpoint is the connection point through which Claude reaches your Grafana Cloud stack, and because it is hosted, your team does not have to run it. The listing says that this one endpoint carries everything the plugin offers: queries on metrics, logs, traces, and profiles, incident investigation, and actions on dashboards and alerts.